Tool-result clearing in the Claude API (`clear_tool_uses_20250919`, beta `context-management-2025-06-27`) removes old results from the conversation outright, leaving only placeholders. After it fires, an agent that needs the cleared material has two paths. It can work from its own notes together with whichever recent results survived, or it can call the tool again to re-fetch the content. Thorough notes make the first path fine. Sparse notes mean the final synthesis can miss details that the agent saw earlier but never recorded.